**Q: We've got a pile of files to push into Zoom IQ, some big enough that I'd like to send them in parts. I went hunting for a dedicated upload permission and came up empty. What do I request?**

The Zoom IQ upload APIs fall under the conversation write scopes. In the classic OAuth scope list kept by the Zoom plugin (`classic-scopes.md` in anthropics/knowledge-work-plugins), three upload APIs are associated with `iq_conversation:write` and `iq_conversation:write:admin`: Upload IQ file, Upload iq multipart file, and Initiate and complete a multipart upload. The last two are the ones that deal with multipart uploads. Either scope lists all three, so the choice between them follows their descriptions, "Manage your conversations information" versus "Manage all conversations information".